# Worked example: the clocks on one session in a Claude Code self-hosted environment

This example follows a cloud session through a Claude Code self-hosted environment (public beta, Team and Enterprise plans) that uses the orchestrator to start runners on demand.

**1. Waiting for a runner.** Suppose the platform's p99 time from spawn request to runner registration is 300 seconds, including time spent waiting for capacity. The default `--expected-spawn-seconds` of 120 is too short, because the value acts as the server-side lease sent with each poll, and a lapsed lease gets the session re-offered with a fresh order ID. The operator sets `--expected-spawn-seconds 300` on all orchestrator replicas, which fits the server's range of 10 to 3600.

**2. Waiting for the child.** The runner clones the repository, and the startup count runs from there.

```bash
claude self-hosted-runner \
  --startup-timeout-min 20 \
  --release-idle-session-min 30 \
  --kill-session-after-min 480
```

With this command, a child process that hasn't initialized 20 minutes after cloning costs the session its slot. The default is 15 minutes, and `0` disables the check.

**3. A turn starts early.** If a turn begins ahead of initialization, the slot is kept until the child's activity channel has been silent for 20 minutes. Versions v2.1.299 through v2.1.308 behaved differently: they released the session, mid-turn included, when the timeout passed with no `user` or `assistant` message. A runner and child binary at v2.1.309 or later avoid that.

**4. The child initializes.** The runner clears the startup count, and the 30-minute `--release-idle-session-min` limit now decides release.

**5. The child hangs.** `--kill-session-after-min 480` is the limit for a session whose child stays alive but stuck.